Seeing how security work is spread across a team, and who has been assigned what, is possible from Claude for users who have a Defense.com portal. The tools `get_workload_analysis` and `get_threats_by_assignee` carry names that correspond to workload and assignment. Both belong to the Defense.com Threat Analysis plugin, whose Claude marketplace listing names viewing team workload and assignments among its features.